Each custom tool listed in a Claude Agent SDK server's `tools` array would take up room in Claude's context window on every turn if nothing deferred it. By default that cost is avoided: Claude starts from a compact list of tool names and pulls in a tool's complete schema when it needs it. The feature responsible is tool search, and the per-turn cost for every tool applies when it is disabled.